A vending-machine operator is building a restocking planner in Java. It should read route files, call the operator's own stock-level function and reach an outside mapping vendor's service. The developer expects to need three assistants, one per kind of capability.

One agent in Claude Managed Agents (beta, header `managed-agents-2026-04-01`) can hold them all. Its `tools` field combines three kinds: pre-built agent tools, MCP tools and custom tools. File reading comes from the pre-built toolset, added as `{"type": "agent_toolset_20260401"}`, and the stock-level function is a custom tool. If the vendor offers an MCP server, meaning a server that provides standardized third-party capabilities, it is listed in a separate field, `mcp_servers`.

That field's spelling varies by SDK. This developer writes `mcpServers` in Java, as PHP developers do. C# uses `McpServers` and Go uses `MCPServers`. Those two SDKs also spell the tools field `Tools`.